Claude Mythos 5.2 is a restricted-access Anthropic model. Only organizations verified through one of Anthropic's verification programs can use it, and the Cyber Verification Program is one such program. In what it can do, in its specifications, and in what it costs, Claude Mythos 5.2 is the same as Claude Fable 5.2. An organization has two ways to ask for access: it can apply to the verification program that covers its use case, or it can contact its account team.